Kwame promoted his language-tutoring plugin in a newsletter and then released a major update. He has three questions: do people who look at the listing actually install it, where do installs come from, and how many users are still on the old release?

The **Usage** tab on the published plugin's page in the Claude directory developer portal has a group of figures for each.

* **Directory funnel** gives listing views, install clicks, and installs.
* **Reach** gives installs, active accounts, and retention. Installs are broken out by surface and by where the install came from, such as the **Discover** tab.
* **Versions** gives the share of accounts on each version.

Kwame can pick a period of up to 90 days. The figures are computed once a day in UTC, so he checks the date the data runs through before comparing it with his newsletter's send date.